**Sequence for a non-lawyer certifying an aia-generation assessment**

The aia-generation skill, in the ai-governance-legal plugin of anthropics/claude-for-legal, treats certification of an AI impact assessment (AIA) as a step with legal consequences.

**First, the draft.** In the default template, Section 6 holds a subsection per applicable regulatory regime, each with the system's tier and pinpoint citation, prohibited practices triggered, cited obligations, effective or enforcement dates, and unsettled interpretations. A DRAFT for attorney review can be produced without passing any gate.

**Next, verification.** According to the template's "Cite check" notice, those citations are AI-generated and unverified against primary sources. Pinpoint, currency and delegated or implementing acts must be confirmed in Westlaw, EUR-Lex or the firm's platform before certification or reliance. Source tags set the order of work: a citation with a `verify` tag, such as `[web search — verify]`, has higher fabrication risk and is checked ahead of one tagged `[EUR-Lex]`.

**Then, the gate.** Before marking Status: APPROVED, Claude is told to read `## Who's using this` in the plugin's CLAUDE.md. A Non-lawyer is asked, "Have you reviewed this with an attorney?" The company will rely on the certified record if a regulator or affected party asks how the use case was assessed, and the skill requires an explicit yes to proceed.

**If the answer is no, the brief.** The skill calls for a one-page summary of the system, regulatory classification, identified risks, mitigations in place, residual risk, open questions and what to ask before certifying.

**Finding counsel.** The suggested starting point is a professional regulator's referral service: the state bar in the US, the SRA/Bar Standards Board in England & Wales, the Law Society in Scotland, NI, Ireland, Canada or Australia, or the local equivalent.